**Anthropic Trust Center**

The Anthropic Trust Center is a website at `https://trust.anthropic.com` where Claude Code users can find more information on trust and safety. Anthropic names two destinations for that topic, and the Trust Center is one of them. The other is the Transparency Hub, which has its own address at `https://www.anthropic.com/transparency`.